No monitoring library has ever been added to the Java application that a theater uses to draft seating-change emails with Claude. Its developer wants to watch each request print to the console on a laptop before choosing a monitoring vendor.

OpenTelemetry tracing in the Anthropic Java SDK provides this: the SDK emits a span, a record of one unit of work, for every request it sends. Because the application doesn't use the OpenTelemetry SDK yet, its build needs two more dependencies:

- `io.opentelemetry:opentelemetry-sdk`
- `io.opentelemetry:opentelemetry-exporter-logging`

Both go in at the latest version on Maven Central. Together they install the OpenTelemetry SDK with a console exporter, which prints the spans. The Anthropic SDK dependency, `com.anthropic:anthropic-java`, follows a different rule: it should be at least version 3.27.0. A Java application that already uses the OpenTelemetry SDK doesn't need this extra step.